**Q: I'm new to this. How do I confirm that the authorization server I connected to Claude Tag works end to end?**

Go to a Slack channel where the connection applies, open a new thread, and ask Claude for a small read against your API:

```text
@Claude call GET /openapi.json on https://api.example.com and tell me what the API offers.
```

Then check two sets of logs. Your authorization server should show a JWT bearer grant whose identity token has your **Subject prefix**, the value that the subjects of your organization's tokens start with. Your API should show a request carrying the access token that your server issued. Don't test from a direct message with `@Claude`, because federated connections work only in agent sessions such as a channel.